**Worked example: a study route for a tool-using agent on Vertex AI**

A developer's team uses Google Cloud, and she plans to build an agent in which Claude calls tools. She picks "Claude on Google Cloud" in Claude Academy, because that course is about reaching Claude through Google Cloud's Vertex AI and has a lesson named "Vertex AI Setup". After that lesson, she maps her project onto three modules.

*Step 1: tools.* In "Tool use with Claude" she studies tool functions and tool schemas first, then how to handle message blocks and send tool results. The module moves on to multi-turn conversations with tools and to using multiple tools. Its last four lessons are "The batch tool", "Tools for structured data", "The text edit tool" and "The web search tool".

*Step 2: MCP.* The Model Context Protocol (MCP) is an open standard, and the module of the same name teaches MCP clients, defining tools with MCP, the server inspector and implementing a client. She also finds paired lessons for two more MCP subjects: "Defining resources" with "Accessing resources", and "Defining prompts" with "Prompts in the client".

*Step 3: structure.* To decide how the parts should be arranged, she takes "Agents and workflows". It presents three workflow types, which are parallelization, chaining and routing. It then covers agents and tools and environment inspection, and ends its lessons with "Workflows vs agents", the comparison she needs before committing to an agent.